A user does not need to name a service for its tool to be called. With a Jira server attached, a supported model like `claude-sonnet-5-6` treats both "search Jira for open bugs" (explicit) and "what's blocking the release?" (implicit) as requests that fit a tool's described capability. System prompt wording can steer how readily such calls occur. This is how tools are triggered on Model Context Protocol servers linked by the Messages API's beta MCP connector.